A lab automation engineer has robots that run experiments well, but a person still has to decide every next step, and the cycle stalls between rounds. She wonders whether any drug developer is working toward labs where results feed straight back into the next design. Genentech says it is. In a testimonial on Anthropic's Claude for Life Science Teams page, Genentech said Claude is helping it "reshape day-to-day scientific research and lay the foundation for the autonomous labs of the future." Its method is to bring Anthropic's frontier reasoning models into its lab workflows. Genentech described the work as still in progress: it is building "the infrastructure for autonomous, closed-loop discovery" so its scientists can design, execute, and iterate better and faster to deliver more breakthroughs for patients.